Where should the listening loop end? That question comes up while a developer wires a ferry operator's timetable-checking agent, running on Claude Managed Agents, into a Java service. The first draft quits on any event that looks like a pause or a problem.

Only two events justify leaving the loop. One is a terminated session. The other is an idle session whose stop reason is something other than `requires_action`, which means that the session is waiting on the client. A `requires_action` idle and a session error both call for continued streaming, because work can stay open.

```java
try (var stream = client.beta().sessions().events().streamStreaming(session.id())) {
    for (var event : stream) { // Java SDK 3.3.0+
        if (event.isSessionStatusIdle()) {
            if (!event.asSessionStatusIdle().stopReason().isRequiresAction()) break;
        } else if (event.isSessionError()) {
            System.out.println("\n[Error]");
        } else if (event.isSessionStatusTerminated()) {
            break;
        }
    }
}
```